**An approved command that never ran**

Jonas, a mobile app developer, approved a build command, and then Claude Code restarted. He later finds that the build never happened. The command's result begins:

```text
This call was not run. Claude Code could not confirm that the shell is back in the directory where it was approved.
```

After a restart, Claude Code may hold back a shell command that was already approved when it can't confirm the shell's location. The message's third sentence lists possible reasons. The directory may be gone or replaced, may lie outside the directory where the session started, or may be one that Claude Code needs approval to enter or is not allowed to examine.

That sentence can instead read `It does not keep track of that directory across a restart in a session that has been in a worktree.` In either case, Jonas lets Claude continue.